The owner of an online bookshop would like a nightly printout of which note files the catalog agent keeps. Until now, the developer has asked the agent itself to recite them.

Those notes live in a memory store, a beta Claude Managed Agents feature in which each saved text document, called a memory, is addressed by a path. The API lists them directly. In the Python SDK:

```python
page = client.beta.memory_stores.memories.list(
    store.id,
    path_prefix="/",
)
for item in page.data:
    print(item.type, item.path)
```

The first argument is the store's ID, and `path_prefix="/"` starts at the root. Each item in `page.data` exposes a `type` and a `path`. Results come back in a stable, server-defined order. If beta headers are set by hand, memory store calls take `agent-memory-2026-07-22`, never together with `managed-agents-2026-04-01` (a `400` error); Amazon Bedrock uses `managed-agents-2026-04-01` only.